People who work in Word, Excel, PowerPoint or Outlook can get Claude's help with analysis, drafting and editing while staying in the document they have open. The help comes through a sidebar, and context follows the user when moving from one app to another. Anthropic offers this integration under the name Claude for Microsoft 365.